**`program_error` after exhausted retries**

`program_error` can end a Claude Managed Agents workflow run (beta) when one of its threads fails. A thread fails when a model request is rate limited or the model is overloaded and the `session.error` on its stream has `retry_status.type` set to `exhausted`. If the workflow, the program that the agent wrote, lets that failure end the run, the run ends with `program_error`. That error doesn't name the cause, so read the failed threads' events to find it.